**Q: My code lives on a cloud VM, not my laptop. Can Claude Desktop work on it there, and will a long task die when I shut the lid?**

An SSH session in Claude Desktop covers both needs. In an SSH session, Claude Code runs on a remote machine, such as a dev box or a cloud VM, while you keep working in the Claude Desktop app on your own computer. You can use it to work with the code stored on that remote machine, and you can leave a task running there after you close your laptop. To set one up, you add an SSH connection in Claude Desktop, choose a folder on the remote machine, and send your task.